**Why `permissions.defaultMode` isn't applied**

A `permissions.defaultMode` value in Claude Code settings can be present and still have no effect. One cause lies in the environment and not in the settings file: Claude Code disregards that setting whenever the variable `CLAUDE_CODE_SUBPROCESS_ENV_SCRUB` is set. A message starting with `defaultMode ignored` or `permissions.defaultMode doesn't apply` and naming the variable confirms that this is the reason.